**Moving a bash tool prototype from a laptop to a server**

A prototype that lets `claude-opus-5-6` request shell commands through `bash_20250124` often runs in the developer's own terminal. The application, and never Claude, executes those commands, so four things need to change before deployment.

| Prototype habit | Server practice |
| --- | --- |
| The shell runs on the developer's machine under their account | Run it in a container or virtual machine, as the user with the fewest privileges that still gets the job done |
| Any command runs, or a few are banned | Check each command against an allowlist (not a blocklist) first, and limit CPU, memory and disk for the shell process, for example through `ulimit` |
| Audit lines scroll past in the terminal | Send them to a file or logging pipeline |
| Output is returned whole | Truncate large output |

**On logs.** Python audit records written after a plain `logging.basicConfig(level=logging.INFO, format="%(asctime)s %(message)s")` land on `stderr` by default, and they are kept only once you direct them somewhere. A server handles many requests, so add whatever links a record to its request, such as the end user and the `tool_use_id`.

**On output size.** The API does not shorten tool results, and an oversized request is rejected. This Python function guards against token limit issues:

```python
def truncate_output(output, max_lines=100):
    lines = output.split("\n")
    if len(lines) > max_lines:
        truncated = "\n".join(lines[:max_lines])
        return f"{truncated}\n\n... Output truncated ({len(lines)} total lines) ..."
    return output
```

Output that splits into 100 lines or fewer passes through unchanged. Output that splits into 250 lines becomes the first 100, a blank line, and `... Output truncated (250 total lines) ...`.